**Isn't the "Powered by Claude" directory where you find consultants who'll implement Claude for you?**

No. The Powered by Claude directory is a list of businesses that use Claude in what they offer their own customers. Anthropic describes these businesses as using Claude "to build better, faster, and safer product experiences for their customers." If you want a firm to help you adopt Claude, the relevant listing is a different one on Anthropic's Claude partners page: the services and reseller partner directory, which covers the services partners and resellers who help businesses buy, deploy and build with Claude.